The Microsoft Dataverse plugin, which connects AI coding agents to Microsoft Dataverse, states its aim in its listing on claude.com. The goal given there is "making Dataverse accessible, secure, and easy to operate for both developers and business users." The statement names three qualities and two audiences, placing business users alongside the developers as intended users of the plugin.